`/v1/deployments/{deployment_id}` is the base path for operating on an existing scheduled deployment (an agent run on a cron schedule) in Claude Managed Agents (beta). A `POST` to that path is UpdateDeployment, which changes the configuration. Four sub-paths, also called with `POST`, cover the other operations:

```
POST /v1/deployments/{deployment_id}
POST /v1/deployments/{deployment_id}/pause
POST /v1/deployments/{deployment_id}/unpause
POST /v1/deployments/{deployment_id}/archive
POST /v1/deployments/{deployment_id}/run
```

Creation is the exception, because no ID exists yet: it goes to `POST /v1/deployments`.